Priya teaches a systems programming course and wants a slide showing the order in which a Linux bot gets from launch into a Zoom Video SDK session. The complete example in the Video SDK for Linux architecture guide of the partner-built Zoom plugin (anthropics/knowledge-work-plugins) does it in four steps: create the SDK object, initialize it, register a delegate (the class that receives SDK callbacks), and join.

```cpp
// 1. Create SDK
IZoomVideoSDK* sdk = CreateZoomVideoSDKObj();

// 2. Initialize
ZoomVideoSDKInitParams init_params;
init_params.domain = "https://zoom.us";
init_params.enableLog = true;
init_params.logFilePrefix = "bot";
init_params.videoRawDataMemoryMode = ZoomVideoSDKRawDataMemoryModeHeap;
init_params.shareRawDataMemoryMode = ZoomVideoSDKRawDataMemoryModeHeap;
init_params.audioRawDataMemoryMode = ZoomVideoSDKRawDataMemoryModeHeap;
sdk->initialize(init_params);

// 3. Add delegate
sdk->addListener(new BotDelegate());

// 4. Join session
IZoomVideoSDKSession* session = sdk->joinSession(ctx);
```

In step two the parameters carry the domain, logging settings and heap memory modes. In step four, `ctx` is a `ZoomVideoSDKSessionContext` filled in with the session details just before the call.